**Q: Any real numbers on switching effort mid-conversation with Opus 5.5? I'd like evidence before I build it.**

A Claude Cookbook latency test published November 2, 2026 had Opus 5.5 decide four claims in one Claude API conversation, of which only the fourth was hard. Each setup ran five times, and the times are medians.

With high effort on every claim, the first three took 12.6s and the total was 17.3s. With low effort on the three routine claims, then a system message raising effort to high for the fourth (beta `mid-conversation-output-config-2026-07-01`), the first three took 9.3s and the total was 13.0s. That saved 3.3 seconds on the routine claims and 4.3 seconds overall. Both setups got 20/20 decisions right. Latency varies with service conditions, so your runs may differ.